**Q: The lesson page I linked already lists its standard. Once Claude fetches it, standards grounding is covered, correct?**

It isn't. In Anthropic's `k12-lesson-differentiation` skill, the English language arts (ELA) reference says that fetching a lesson by URL completes Step 1 only, the step that identifies the lesson to be adapted. The fetch does not replace Step 2, called "Ground in standards", and Claude is told to continue to that step afterwards. The reference is firm about the stakes: skipping Step 2 after a URL fetch is "the same critical failure as skipping it for an uploaded lesson."